**The `ce-claude-code-managed-settings-2026-10-06` beta header**

`ce-claude-code-managed-settings-2026-10-06` is the `anthropic-beta` header value required on every request to `GET /v1/organizations/claude_code/managed_settings/rbac_groups`, the endpoint that lists RBAC Groups with Claude Code managed settings.

```
anthropic-beta: ce-claude-code-managed-settings-2026-10-06
```

Omitting the header produces a `404` response. The same status is returned when the calling organization is not enabled for this beta. The Claude Code Managed Settings API is available to Claude Enterprise organizations only.